A freelance developer watches a helper agent work inside his session in the browser and wants to send it a message while it runs. Meanwhile, an admin at his client's company has a queued session that won't start, because it is being kept away from the company's machines that already failed it.

Claude Code 2.1.345 brought a Claude Code on the web feature for each of them.

The developer gets a message box in a running subagent's panel. It appears in most new cloud and Remote Control sessions. For Remote Control, it needs Claude Code v2.1.339 or later.

The admin gets a "Retry on any runner" option. It applies when a queued session in a self-hosted environment is being kept off runners that already failed it, and it is an option for admins.